**Why the collector shows activity but no conversation text**

Tomás coaches a team of junior web developers and wants to read what they ask Claude Code in the terminal, so that he can teach better prompting. The organization's OpenTelemetry collector, set as **OTLP endpoint** in the Enterprise Admin Console, receives metrics and logs, yet no prompt text appears.

The setting he needs is **Content capture** in the same console. Claude Code sends prompts, responses, tool details, tool content, and raw API bodies to the collector only if an administrator selects them there.

Two choices bring more than their names suggest. Selecting prompts sends responses as well, so Tomás gets both sides of each exchange. Raw API bodies hold full requests and responses, which means that they include prompts, responses, and tool content even when those items weren't selected.